**Q: I lead a design team and I'm curious. When a Cowork plugin gets customized for us, what search is suggested for spotting our design software?**

The cowork-plugin-customizer skill, in the cowork-plugin-management plugin of Anthropic's knowledge-work-plugins repository, answers this in its `search-strategies.md` reference. For the design category it suggests a single query with three product names: "Figma" OR "Sketch" OR "Adobe XD".

The reference adds two clues to look for when identifying the organization's design tool: design file links and handoff discussions. The query and clues belong to the file's "Finding Tool Names" group, which helps gather organizational context during plugin customization.